A developer at an online bookstore has just hooked the shop's Claude API assistant up to a vendor's hosted tools. Now she is sketching a special rule set for them, on the assumption that Claude decides differently when a tool lives on another company's server.

The assumption is mistaken. The vendor's server is a remote MCP server, one that provides remote access to services and tools through the MCP protocol, and she connected it with the Anthropic MCP connector API. Once a remote MCP server is connected, its tools follow the same triggering behavior as any other tool. Triggering behavior here means when Claude uses a tool.

She can therefore set aside the idea of a separate triggering model for remote tools. What she knows about when Claude uses the assistant's other tools also applies to the vendor's remote MCP tools.